**Q: Claims are in SQL Server. What does the anthropics/healthcare fraud-detection skill need from me to look at them?**

A: A read-only connection string, or `psql`/`sqlcmd` credentials. The skill's LOAD-CLAIMS guide handles Postgres, Snowflake, SQL Server, BigQuery and Oracle the same way: Claude asks for that access and then samples the data with DuckDB, attaching the database, describing it, and pulling 100 rows from a table:

```
duckdb -c "ATTACH '<conn>' AS src; DESCRIBE; SELECT * FROM src.<t> LIMIT 100"
```

Here `<conn>` stands for the connection string and `<t>` for the table name. The guide notes that DuckDB has native scanners for most of these databases.